Priya maintains the login code for a ticketing company, and she wants a refactor of it thought through before any file changes. Claude Code's agent teams can do this. An agent team is a group of Claude Code sessions in which one lead session spawns and coordinates teammates. The feature is experimental and off by default, so she first sets `CLAUDE_CODE_EXPERIMENTAL_AGENT_TEAMS=1` in her settings.json or environment.

For complex or risky work, she starts the lead in plan mode:

```bash
claude --permission-mode plan
```

Then she asks for the teammate:

```text
Spawn an architect teammate to refactor the authentication module.
```

Because the lead was in plan mode when Claude spawned it, the architect teammate also works in plan mode until its plan is ready. If Priya leaves the teammate's permission mode unchanged, Claude Code approves that plan automatically, without the lead reviewing it.